**Q: So I'm forever digging through HubSpot to find a contact or check where a deal stands. Does the Zapier for Sales plugin have anything for that?**

That job belongs to its lead-lookup component. According to the Zapier for Sales listing on the Claude marketplace, lead-lookup finds contacts, leads and deals through Zapier in Follow Up Boss, Salesforce, HubSpot, Pipedrive, Close or LeadConnector. HubSpot is one of those six. Beyond finding records, the component adds notes and tasks, and it answers pipeline questions, meaning questions about your deals in progress. You could ask it to find a HubSpot contact, add a note, and create a task.